A sales operations analyst is about to build her first prospect lists with Claude and assumes that every company she searches for is the same kind of record. She wonders why some searches would behave differently from others.

The answer lies in the prospect skill of the Common Room plugin, a partner-built plugin in the GitHub repository anthropics/knowledge-work-plugins. Its Common Room Prospector usage guide separates two object types. `ProspectorCompany` stands for net-new companies, and `Organization` stands for accounts that are already in Common Room. The guide labels this distinction "Critical" and says never to conflate the two. Its reason is that the types have different fields and different filter sets, so what she can see and filter on depends on which type her request concerns.